**Is there a special argument that turns on images?**

Developers looking for an image switch won't find one in Anthropic's Python vision example for the Claude Messages API. The picture is placed in the message content, and the top-level arguments stay the three that a plain text request uses:

```python
import anthropic

content = [
    {"type": "image", "source": {"type": "url", "url": "https://platform.claude.com/docs/images/vision-example.jpg"}},
    {"type": "text", "text": "What is in the above image?"},
]
message = anthropic.Anthropic().messages.create(
    model="claude-opus-5-6",
    max_tokens=1024,
    messages=[{"role": "user", "content": content}],
)
```

Text and image requests alike go through the ordinary method, `anthropic.Anthropic().messages.create(...)`.